**Where request settings go in the Anthropic SDK for Go**

The model, the messages and the `MaxTokens` value of a Claude API request are not separate arguments in Go. They are fields of one struct, and the getting-started example for the Anthropic SDK for Go sets exactly those three: `MaxTokens`, `Messages` and `Model`. That struct type is `anthropic.MessageNewParams`, and it follows a context as the second argument to `client.Messages.New`.

```go
params := anthropic.MessageNewParams{
	MaxTokens: 1024,
	Messages: []anthropic.MessageParam{
		anthropic.NewUserMessage(anthropic.NewTextBlock("What is a quaternion?")),
	},
	Model: anthropic.ModelClaudeOpus5_6,
}
message, err := client.Messages.New(context.TODO(), params)
```